An engineer at a lending company has written her reviewer prompt and her tool definitions, and she is now adapting sample code into her own repository. One argument in the sample mentions a cookbook, and she wonders whether deleting it will break anything.

The sample is the Claude Cookbook's MongoDB Atlas fraud-review agent, which runs on Claude Managed Agents. The Python SDK creates an agent with custom tools through the `client.beta` namespace:

```python
agent = client.beta.agents.create(
    name="MongoDB Atlas fraud reviewer",
    model=MODEL,
    system=SYSTEM,
    tools=TOOLS,
)
```

`MODEL` is the model to use, `SYSTEM` is the system prompt string, and `TOOLS` is a list of definitions, each with `"type": "custom"`, a `name`, a `description` and an `input_schema`.

The cookbook's version also passes `metadata={"anthropic_cookbook": "claude-cookbooks/cma-with-mongodb-atlas"}`. That argument only tells Anthropic which cookbook the agent came from, so she can safely remove it.